The Video Generator plugin, which MegaScenes lists in the Claude marketplace, makes MP4 videos from ordered text cards. On the question of how those cards are produced, the developer's listing states: "Cards rendered locally without a generative media model." MegaScenes is making two claims in that sentence: the rendering happens locally, and it involves no generative media model.